**How many beta flags does a compacting request need once it sets a mismatch policy for thinking?**

It needs two. On Claude models with preserved thinking, such as Claude Fable 5.1, a prefix check compares each thinking block you send back with the conversation that produced it. The field `thinking.block_binding.prefix_mismatch_behavior` decides what happens when a block fails, and it requires the `thinking-binding-controls-2026-08-01` beta header. Compaction is a beta with its own header, `compact-2026-09-04`. With the Python SDK, list both:

```python
response = client.beta.messages.create(
    model="claude-fable-5-1",
    max_tokens=8192,
    betas=["compact-2026-09-04", "thinking-binding-controls-2026-08-01"],
    thinking={
        "type": "adaptive",
        "block_binding": {"prefix_mismatch_behavior": "drop_block"},
    },
    messages=history,
)
```

Here `history` is your message list, with the compaction block first and the kept turns after it.